**`apiServerCIDRs` and `apiServerPort` in brief**

`egress.gateway.apiServerCIDRs` in `cma-values.yaml` lists the cluster's API endpoint for the self-hosted Claude Managed Agents egress gateway setup on Kubernetes. `kubectl get endpoints kubernetes -n default` prints the addresses and the port. Set `egress.gateway.apiServerPort` too if that port differs from 443. One exception applies where Amazon VPC CNI enforces network policy: `apiServerPort` remains `443`, and `apiServerCIDRs` gains the `CLUSTER-IP` from `kubectl get service kubernetes -n default`, written as a `/32`.